# A conversation about zero data retention and Claude Opus 5.6

**Developer:** Our staging call to `claude-opus-5-6` on the Claude API returns a 400 error, and the body looks fine. Could the account be the cause?

**Platform lead:** It could. Claude Opus 5.6 is a Covered Model, unlike the Opus and Sonnet models that teams migrate from. It needs 30-day data retention unless the organization is eligible to run it with zero data retention, or ZDR. A request that misses the requirement gets a 400.

**Developer:** Does every organization have work to do?

**Platform lead:** No. Under standard data retention, nothing changes. Enterprise Frontier Safeguards ZDR also lets you use the model. The remaining case is Legacy ZDR, which is the name for any other ZDR arrangement.

**Developer:** And what happens there?

**Platform lead:** You check eligibility before sending traffic. Some Legacy ZDR organizations can't use Claude Opus 5.6 under that arrangement, and some have to get approval or accept terms first.

**Developer:** Suppose the answer is no.

**Platform lead:** Then you enable 30-day retention for one workspace and call Claude Opus 5.6 from it.

**Developer:** Can I turn that on just for my service's requests?

**Platform lead:** The setting covers the whole workspace. Any workload that needs Legacy ZDR has to live in a different workspace and use a model that doesn't require retention.